An engineer building a museum audio-guide script generator in Java was told to use the Google Cloud offering of Claude that Anthropic itself manages. She added the `anthropic-java-vertex` artifact, which actually serves the Google managed offering. For Claude Models on Google Cloud (Anthropic managed), the Anthropic Java SDK has its own dependency, `com.anthropic:anthropic-java-google-cloud`. It contains `GoogleCloudBackend`, a backend that is in beta.

She installs the artifact alongside `anthropic-java` at the same version and creates the backend with either `GoogleCloudBackend.builder()` or `GoogleCloudBackend.fromEnv()`. The `fromEnv()` form reads `ANTHROPIC_GOOGLE_CLOUD_WORKSPACE_ID`, `ANTHROPIC_GOOGLE_CLOUD_PROJECT` and Google Application Default Credentials. A backend is the platform-specific object that the client builder takes in `.backend()`:

```java
AnthropicClient client = AnthropicOkHttpClient.builder()
    .backend(GoogleCloudBackend.fromEnv())
    .build();
```